`/status-report` is a slash command of the Operations plugin in Anthropic's anthropics/knowledge-work-plugins repository. It generates a status report for leadership that contains project updates, KPIs (key performance indicators), risks and action items.

```
/status-report
```

The material for the report comes from one of two places: the command pulls updates from the user's connected tools, or it asks the user for input.